A student might notice that a Claude feature behaves differently on a campus account than the general description suggests. One likely explanation is that the university has customized certain features or set specific policies, which institutions may do with the accounts they sponsor. This university-sponsored way of using Claude is called Claude for Education. Questions about which local rules apply should go to the IT department at the student's own university.